A maintainer, Rafael, found public debate slow and proposed settling an architecture question for the Model Context Protocol (MCP) in a closed chat room with a few trusted colleagues, leaving no public trace.

SEP-994 (created 2025-07-17), MCP's communication practices proposal, treats private channels on the MCP Discord server as exceptions. They are reserved for three cases: security incidents such as CVEs (publicly catalogued vulnerabilities) and protocol vulnerabilities; people matters such as maintainer discussions and code of conduct issues; and coordination that requires an immediate, focused response. Wanting a quieter debate is not on that list. Even when a private channel is justified, every technical and governance decision must be documented publicly in GitHub, so Rafael's architecture decision has to end up there regardless of where it was discussed.